The earnings command of the equity-research plugin in Anthropic's anthropics/financial-services repository labels its timeliness check "CRITICAL" and places it before the analysis proceeds. Claude is told to search for "[Company] latest earnings results [current year]", to verify that the earnings release falls within the last 3 months, and to confirm that the transcript date matches the release date. When the data turns out to be stale, the command instructs Claude to inform the user and search for the latest.